**Q: Checking my notes on Claude Code 2.1.72: there's a tool for leaving a worktree session, and the Agent tool can take a model per call. Both accurate?**

Both are accurate. Claude Code 2.1.72 added the `ExitWorktree` tool, whose job is to leave a session entered through `EnterWorktree`. In the same release, the `model` parameter was restored on the Agent tool, allowing per-invocation model overrides. One detail is worth adding to your notes: `ExitWorktree` was new in 2.1.72, whereas the `model` parameter was restored, meaning it came back to the Agent tool rather than appearing for the first time.